A subtitle-editing assistant on Claude Fable 5.1 never hands Claude a home-made summary in the middle of a request, so its developer assumes recent reasoning is safe. Her code does pause after compaction when a token threshold is reached, and it keeps the latest turns.

Claude Fable 5.1 runs the preserved-thinking prefix check, which tests returned thinking blocks against the conversation that produced them. Thinking fails that check in three further kinds of turns: those kept by pausing after compaction at a token threshold, those Claude produced while your own code was summarizing in the background, and those that follow a cut in the conversation.

For any of them, remove the `thinking` and `redacted_thinking` blocks and leave the other blocks, or send `prefix_mismatch_behavior: "drop_block"` (beta header `thinking-binding-controls-2026-08-01`) on every request that includes them. Claude then reads the turns without that thinking, and output tokens can increase.